**Q: Nothing is arriving at my OpenTelemetry collector from the Claude Agent SDK, and there's no error anywhere. How do I get it to tell me what's going wrong?**

Set `CLAUDE_CODE_OTEL_DIAG_STDERR=1` alongside your exporter variables, such as `OTEL_METRICS_EXPORTER` and `OTEL_EXPORTER_OTLP_ENDPOINT`. You then read the exporter errors through the SDK: Python provides a `stderr` callback, and TypeScript provides a `stderr` option.

The silence you're seeing is the default behavior. When the endpoint can't be reached or rejects the data, the agent still runs, the Claude Code CLI discards the telemetry, and your application receives no error.